The conformance pass rate of a Model Context Protocol (MCP) SDK is calculated against applicable required tests only, namely tests for the specification version that the SDK targets. Four groups are excluded: tests marked as pending or skipped, tests for experimental features, legacy backward-compatibility tests (unless the SDK claims legacy support), and tests labeled `disputed` in the conformance repository, which stay out until the dispute is resolved.